**Sending a CI failure alert into Claude Code from a channel**

Suppose a build has failed on main and the alert should reach Claude in a Claude Code session, marked with a severity and a run ID. A channel does this job: it is an MCP server that pushes events into the session, available in research preview. The alert text goes in `content`, and the severity and run ID go in `meta`. In TypeScript with `@modelcontextprotocol/sdk`, the method that sends it is `notification()` on the `Server` instance, named `mcp` below.

```ts
const content = 'build failed on main: https://ci.example.com/run/1234'
const meta = { severity: 'high', run_id: '1234' }

await mcp.notification({
  method: 'notifications/claude/channel',
  params: { content, meta },
})
```